**Endpoint security prompts when Claude Code starts on Windows**

Endpoint security tools that gate `powershell.exe` used to prompt when Claude Code started on Windows, because it spawned PowerShell to read process creation times. Those prompts stopped with version 2.1.221 on August 4, 2026. The release obtained the same creation times a different way, using a native kernel32 call.